Plugin catalogs for Claude Code can live in four kinds of places: on GitHub, in a git repository on any host, in a local directory or file, or as a `marketplace.json` served from an `https://` URL. Whichever applies, one command registers the catalog, after which it should be listed on the **Marketplaces** tab of `/plugin`. In your shell that command is `claude plugin marketplace add` followed by the source; in a session it is `/plugin marketplace add`, which can be shortened to `/plugin market add`.